**Risk detection is already on for our self-hosted Claude Managed Agents setup, but I picked the wrong set of agents. How do I edit the list?**

The selection can be changed after setup. In the console on your server, go to **Risk detection**, click **More actions** (the ⋯ button), and then click **Select agents**. There you change which agents risk detection reviews when it checks recent sessions for risks.

**More actions** is also where the other risk detection controls live in self-hosted Claude Managed Agents: **Auto-pause**, which pauses agents automatically, and **Turn off risk detection**, which stops the checks.